Having seen healthy cache reads with one Claude model is not enough evidence that caching is healthy after a switch to another, so the check gets repeated once a model decision is made. Skipping it risks mistaking a caching problem for the cost behavior of the new model. One fact behind this rule is the per-model scope of the Claude prompt cache.